**Q: What do I need lined up before starting Claude Academy's "Claude on Google Cloud"?**

Four things, two of them skills and two of them forms of access:

- Proficiency in Python programming
- Basic knowledge of handling JSON data
- A Google Cloud account with Agent Platform access
- A Claude API key

Note the difference in level between the two skills: Python calls for proficiency, while JSON only calls for basic knowledge. The Google Cloud account has to include access to Agent Platform, since the course works with Claude models through it. The Claude API key is required alongside that account, because the project in the course's Model Context Protocol section calls the Claude API directly.